**If I enable "include sensitive topics in memory" in Claude, it goes back and picks up sensitive details from my older chats, correct?**

No. The setting, which lets Claude remember subjects such as health or religious beliefs that it leaves out by default, works only going forward. Anthropic states that anything from before you turned it on is not saved retroactively. From the moment it is enabled, you will also be told when it comes into play: a notice appears every time Claude saves something on one of these sensitive topics to memory. Anthropic described this behavior in its memory announcement of August 25, 2026.